Most of what an airline's baggage-policy bot sends is the same long policy text, served from the prompt cache. Its owner is weighing a move off Claude Sonnet 5.5 and wonders whether that reused text will cost more elsewhere.

Prompt cache reads are billed as a share of the base input price, and the share depends on the model:

- **5%:** Claude Sonnet 5.5, Claude Sonnet 5.6, Claude Opus 5.5, Claude Opus 5.6
- **2.5%:** Claude Fable 5.2, Claude Fable 5.1, Claude Mythos 5.2, Claude Mythos 5.1
- **10%:** other models

Moving to Claude Sonnet 5.6 changes nothing here, since both Sonnet models charge $2 per million input tokens, which makes a read $0.10. Claude Opus 5.6 ($4 at 5%) and Claude Fable 5.2 ($8 at 2.5%) each work out to $0.20 per million cached tokens read.